**The Kiteworks MCP Server: What It Is and How It Connects**

The Kiteworks MCP Server is a plugin in the Claude marketplace, listed at claude.com/marketplace/plugins/kiteworks-mcp-server with an "Add to Claude" button. The one-line description on the listing reads: "Securely connect AI assistants to your Kiteworks instance for file, folder, and search operations".

The letters MCP in the name stand for Model Context Protocol. This protocol is the channel through which Large Language Model (LLM) applications interact with a user's Kiteworks instance when the server is in place. According to the marketplace listing, the server gives AI assistants the ability to manage three kinds of things within the Kiteworks environment: files, folders, and user information. The listing also states that it does so "while maintaining enterprise-grade security", which is the listing's own characterization of the product.

One specific security mechanism is named among the key features. The server uses OAuth 2.1, and the flow it uses is the Authorization Code flow with PKCE.

Search is one of the three kinds of operation named in the one-line description, alongside file and folder operations. It applies to both files and folders, and it offers four ways to find them: by name, by path, by content, and by date range. An assistant connected through the server can therefore look for an item by what it is called, by where it sits, by what it contains, or by a span of dates.